Even a `localhost` redirect URI can't be added without conditions while Anthropic is reviewing your app. The local address needs no proof of its own, but the homepage's domain has to be proven for this edit, as for any other edit to the list in that period. A new non-local address additionally needs its own proven domain, whereas the URIs you registered earlier are left unchecked. Sign in with Claude (beta) applies these stricter redirect URI rules during a review.